**If I polish an RFP answer in Claude, do I have to paste it back into Loopio by hand?**

No. With the Loopio plugin, you can refine an answer in Claude and save it to a Loopio project entry directly from the conversation. Loopio's Claude Marketplace listing calls this capability "Respond Easily" and frames it as meeting your experts where they are. The plugin's tools for project entries include `create_project_entry` and `update_project_entry`. Loopio is an AI-powered RFP and proposal response platform, and the plugin requires an active Loopio subscription.